Which kind of encryption key should it be? An engineer at a solar installer, creating an Amazon S3 bucket by hand for a Claude quoting assistant, is tempted to reuse a multi-region key from another AWS account.

The bucket is for customer-owned storage in Enterprise Frontier Safeguards (EFS), a beta that keeps Sealed Safety Data in your own cloud account. With your own tooling, the KMS key must match the CloudFormation template from the Claude Console's **Connect storage** dialog: single-region, symmetric, and with rotation on. It goes in the bucket's AWS account and in the region where the bucket is created.

She also copies the template's key policy. It lets her account administer the key, and it lets Amazon S3 call `kms:GenerateDataKey` for this account and this bucket, which S3 Inventory needs to deliver its daily reports.